`"disabled"` is a value of `thinking.type` in the Claude Messages API. It stops Claude from thinking at any point in the turn, and the response contains only text and tool calls. Claude Haiku 5.5 and Claude Opus 5 both accept `"disabled"`, provided that effort is `high` or lower. In the Python SDK it is passed to `client.messages.create` as:

```python
thinking={"type": "disabled"}
```